# Questions and answers: data handling in Claude Desktop on third-party (3P)

**Where are conversations, settings, and credentials kept?**
They are kept on the user's device.

**Is there an exception?**
SSH remote sessions are one. The remote host stores those sessions' conversations as well, and for most credential kinds it receives the user's inference credential. Handling at the inference endpoint is a separate matter that depends on the provider.

**Does the `ant-did` file reveal who the user is?**
Its content doesn't. `ant-did` sits in the application-data directory and holds a random identifier for the device and OS user account, generated the first time the app launches in 3P mode. It contains neither a name nor an email address. Anthropic can still link it to an account, or to that account's organization, if a person signs in to Claude or Claude Console from the app.

**Does any export name the user directly?**
The OpenTelemetry export does. Its destination is your organization's own collector, and it doesn't go to Anthropic. The `endUserAttribution` key relates to this user attribution.

**Can `sessionRetentionHold` still keep a user's sessions from being deleted?**
No. Claude Desktop stopped reading that key on December 17, 2026. Users whom the key covered now have their idle sessions deleted under the retention periods that are set for them, and a deleted session can't be recovered. A deployment that still has the key, for example to keep some users' sessions under a legal hold, needs to replace it now.